A theater company's education team has one long play script and 300 discussion questions for schools. The first draft of their Python job pastes the script into each user message, with a slightly different lead-in every time.

Two Claude Platform features fit together here. The Message Batches API processes the requests asynchronously, and prompt caching, which batches support, applies to content that many requests share. The script moves into a `system` text block marked with `cache_control`, and every request receives that identical `system` value:

```python
from anthropic.types.message_create_params import MessageCreateParamsNonStreaming

shared_system = [
    {"type": "text", "text": "You are a literary analyst."},
    {"type": "text", "text": play_script, "cache_control": {"type": "ephemeral"}}
]

def params_for(question):
    return MessageCreateParamsNonStreaming(
        model="claude-opus-5-6",
        max_tokens=16000,
        system=shared_system,
        messages=[{"role": "user", "content": question}]
    )
```

`play_script` is the full text as a string. Only the question changes from one request to the next, and the shared `system` list is built once and reused unchanged.